A junior analyst has a dozen company names for this week's recap and would like to catch bad names before running any funding lookups. Rule 0 of the funding-digest skill, in the S&P Global plugin of Anthropic's anthropics/financial-services repository, covers this: every identifier (a company name or ID) goes through `get_info_from_identifiers` before any funding tool is called. All candidates are batched into a single call, because the tool handles large batches well.

```
get_info_from_identifiers(identifiers=["Together AI", "DeepMind", "Runway ML"])
```

Two things are then checked for each company: whether it resolved at all, and what its `status` field says. The skill calls this the cheapest and most reliable way to catch problems early, and it says this single pre-validation step prevents the majority of empty-result issues.